Sometimes the domains that an API key must reach are unknown when you vault it for Claude Managed Agents. An environment-variable credential can handle that case with `"networking": {"type": "unrestricted"}`, which drops the host list. Treat that as the fallback. Whenever the domains can be written down, list them so that the key can never travel to an unauthorized host. The strongly recommended form for doing so is the `limited` type, as in `"networking": {"type": "limited", "allowed_hosts": ["api.notion.com"]}`.